**Checking a diff against a plan in Claude Code**

Suppose a rate limiter has been written from a plan kept in `PLAN.md`, and the developer wants to know whether all requirements were met, whether the listed edge cases are tested, and whether out-of-scope code was touched. Comments on style are unwanted. The request can be given to Claude Code like this:

```text
Use a subagent to review the rate limiter diff against PLAN.md. Check that every requirement is implemented, the listed edge cases have tests, and nothing outside the task's scope changed. Report gaps, not style preferences.
```

Handing the check to a fresh subagent that did not write the change is what Claude Code's built-in adversarial review step does.